Agent Skills need an evaluation gate before they reach production in an enterprise. A Skill is a directory that holds a `SKILL.md` file and any bundled files, and it gives Claude instructions for a workflow. Adding one can make an agent perform worse in three ways: the Skill can trigger incorrectly, it can conflict with other Skills, or it can supply poor instructions. Because of these risks, admins and architects should require that each Skill be evaluated ahead of any production deployment.